`external_user_details` is an optional object in the body of the Claude API's beta Create User Profile call (`POST /v1/user_profiles`). It holds details about the profiled entity as the platform states them. Its seven fields, each optional, are `account_status`, `country`, `email_hash`, `entity_type`, `name_hash`, `onboarded_at` and `reference_id`. The legacy beta headers `user-profiles-2026-03-24` and `user-profiles-2026-08-18` do not accept this object. They take a top-level `external_id` instead, and `user-profiles-2026-08-18` also takes `external_user_onboarded_at`.

```json
{ "external_user_details": { "country": "US", "entity_type": "individual" } }
```